`ant beta:messages create` is the `ant` CLI command for a Claude API request with a beta header, given through `--beta`. Passing `interleaved-thinking-2025-05-14` enables thinking between tool calls with manual extended thinking. The header works on Claude Sonnet 4.6, where it is deprecated. A YAML heredoc can supply the body.

```bash
ant beta:messages create --beta interleaved-thinking-2025-05-14 <<'YAML'
model: claude-sonnet-4-6
max_tokens: 16000
thinking:
  type: enabled
  budget_tokens: 10000
tools:
  - name: calculator
    description: Perform arithmetic calculations.
    input_schema:
      type: object
      properties:
        expression:
          type: string
          description: The math expression to evaluate.
      required:
        - expression
messages:
  - role: user
    content: "What is 150 times 50?"
YAML
```